A C# service at a dental-supply group reads Claude spend per project across five regional units using the parent organization's key. After the group acquired a sixth unit, the same request began returning `400`.

In the Usage and Cost Analytics API's beta project reports (header `analytics-usage-cost-2026-08-24`), grouping or filtering by project with a parent organization's key fails with `400` when one of the organizations it reads doesn't have access to project tags. Here the new unit lacks that access.

The remedy is to list the other organizations explicitly. In C# the parameter is `OrganizationIds`. Its base name is `organization_ids`; curl sends it as `organization_ids[]`, Java uses `organizationIds`, PHP uses `organizationIDs`, and Go uses `OrganizationIDs`. Listing the five original units removes this cause, but the remaining rules for parent organizations still apply to the request.